**Q: I'd assume low-stock alerts are the most urgent thing Shopify adds to the business pulse. Is that how the skill ranks them?**

No. The business-pulse skill in Anthropic's Small Business plugin gives that rank to fulfillment. It calls Shopify orders that are unfulfilled past SLA "the most actionable thing in the pulse," and it says unfulfilled orders past their promised window belong near the top. The skill offers three reasons: these orders are time-sensitive, they turn into complaints, and no other section of the pulse surfaces them. Low-stock alerts on moving products do feed the same Watch List, along with refunds and returns, but late unfulfilled orders are the items the skill singles out for placement near the top.